**Claude Code plugin folders on claude.ai and in Cowork**

A plugin folder built for Claude Code, meaning a directory of components such as skills, agents, hooks, and MCP servers along with its `plugin.json` manifest, isn't limited to Claude Code. The same folder installs on claude.ai and in Cowork. One caveat applies: those two surfaces support a different subset of components, so what is available there doesn't match Claude Code exactly.